**Questions and answers: porting a Python desktop-automation agent from Claude Opus 4.5 to Claude Opus 5.6**

The agent calls the Claude API with the Python SDK. It uses computer use to perform actions and structured outputs to get a final report as schema-constrained JSON.

*What should the computer use request look like?*

Claude Opus 5.6 takes a toolset entry containing just a type. The beta header of the earlier tool version, for example `computer-use-2025-11-24`, is removed, and no `name` or display size is given:

```python
client.messages.create(
    model="claude-opus-5-6",
    max_tokens=4096,
    tools=[{"type": "computer_toolset_20260801"}],
    messages=[{"role": "user", "content": "Open the display settings."}],
)
```

*My loop handles only the first `tool_use` block. Is that enough?*

No. A `tool_use` block is one request for an action, and Claude Opus 5.6 can put several in a single turn. The loop has to handle each one.

*My dispatcher switches on `input.action`. What replaces it?*

With `computer_toolset_20260801`, the action is the block's `name`. When you build the result for a block, also echo that block's `toolset_name` on it.

*Why does the report call raise a `TypeError`?*

Check how it passes `output_format`, the deprecated structured outputs parameter. From v1.0 onward, the Python SDK raises a `TypeError` if the argument is a schema dictionary. Supply the value as `output_config.format` instead.

*Another call passes a Pydantic model as `output_format`. Must it change too?*

It keeps working if the method is `parse()` or `stream()`. The SDK transmits the model as `output_config`, so neither an edit nor a beta header is required.